**Timeline: an inquiry's first pass through `rfq-to-quote`**

The `rfq-to-quote` skill in the Claude for Manufacturing plugin takes an RFQ (request for quote) to a drafted quote, but not in one sitting. The skill says that building the chain as though it runs in one sitting is the main way it goes wrong.

**On arrival, steps 1 and 2.** The RFQ comes in, and a multi-attachment package counts as one inquiry. It is extracted into an intake form with missing and ambiguous items flagged separately and each tolerance recording how it was read. Every line gets a `geometry_path`: `C2` (drawing), `C1` (STEP file), `B` (prior part), `A` (text only) or `none`.

**Step 3.** The RFQ is checked against the plant's constraints. A hard disqualifier, which must be determinable from stated facts, ends the sequence with a no-bid recommendation and its specific reason before the customer is asked anything. The estimator can override it, and the inquiry stays open.

**Step 4.** Open questions are drafted as sendable email text, covering any drawing with no revision and any change the customer says is pending. The estimator sends them at Gate 1, an approval point; the skill sends nothing to the customer.

**Step 5.** Without waiting for answers, the skill returns a provisional bid/no-bid, per line and overall, for the estimator to confirm or decline at Gate 2.

**The pause.** The customer answers, often days later. This is usually the longest single stretch in quote turnaround.

**When answers arrive.** They re-enter at step 2, not step 5. The gaps register shrinks and step 5 re-scores.

**If none arrive.** The inquiry is marked stale, never cancelled or declined. The stale clock starts when the estimator says the questions went out and `questions_sent_at` is recorded.